A developer writing a test fixture for an idle-session notification from Claude Managed Agents needs five keys in the nested object. One gives the event kind (`type`), one the session (`session_id`), one the organization (`organization_id`) and one the workspace (`workspace_id`). The remaining key, `id`, is deprecated and duplicates the session ID, so `session_01XYZ...` appears twice. Together they form the `data` object of a `session.status_idled` webhook. As a Python dictionary:

```python
data = {
    "type": "session.status_idled",
    "session_id": "session_01XYZ...",
    "organization_id": "8a3d2f1e-...",
    "workspace_id": "c7b0e4d9-...",
    "id": "session_01XYZ...",  # deprecated
}
```